**Reference: the Miro connector's tools, compared by family**

The Miro connector for Claude, found on the claude.com marketplace, lists 24 tools. Each name opens with a prefix for the kind of Miro object involved, so the set can be sorted into families.

| Family | Count | Tool names |
|---|---|---|
| Board and context | 5 | `board_list_items`, `board_create`, `board_search_boards`, `context_explore`, `context_get` |
| Diagram | 2 | `diagram_create`, `diagram_get_dsl` |
| Doc | 3 | `doc_create`, `doc_get`, `doc_update` |
| Image | 3 | `image_get_data`, `image_get_upload_url`, `image_get_url` |
| Table | 3 | `table_create`, `table_list_rows`, `table_sync_rows` |
| Code widget | 5 | `code_widget_create`, `code_widget_delete`, `code_widget_get`, `code_widget_list_items`, `code_widget_update` |
| Comment | 3 | `comment_list_comments`, `comment_reply`, `comment_resolve` |

Several contrasts stand out when the names are read side by side. A tool ending in `_create` appears for boards, diagrams, docs, tables and code widgets, while the image and comment families have none. All three image tool names contain `get`: one for data, one for an upload URL and one for a URL.

Only docs and code widgets have a tool named `update`, namely `doc_update` and `code_widget_update`. Tables instead have `table_sync_rows`. The word `delete` occurs once in the whole list, in `code_widget_delete`, and `search` also occurs once, in `board_search_boards`.

The diagram family is the smallest, with two tools. The code widget family has the most tools under a single prefix, with five, because the five board and context tools are split between two prefixes.